**My support bot makes a second API call whenever Claude declines. Is there a built-in way?**

Yes, server-side fallback on Claude Platform does this for you. When a request is refused, the API retries it on another model within the same call, so your code doesn't have to send that second request itself. The feature is in beta behind the `server-side-fallback-2026-07-01` header and works with supported models such as `claude-opus-5-6`.

Streaming adds one thing to plan for. The second model can take over after the first model's text has already reached your client, so a single streamed response can contain writing from two models. Keep a refusal path too: a stop reason of `refusal` means that no model answered.